# How an MCP-served skill is identified

The Model Context Protocol (MCP) Skills Extension, SEP-2640, serves Agent Skills over MCP. It was created on 2026-04-23 and has Final status, so it records the design as accepted, and later protocol changes appear in the current MCP specification. A skill is a directory that contains at least a `SKILL.md` file of workflow instructions for an agent. Each file in that directory is exposed as an MCP resource.

Three values could serve as a skill's identity, and they have different reach.

**The name** is only a label. Names within one server's `skills/list` result SHOULD be unique, but nothing guarantees it. The skills at `acme/billing/refunds` and `acme/support/refunds` are both called `refunds`, and a skill nested inside another may carry the same name as a top-level skill. Hosts, the applications that connect to servers, MUST NOT assume that names are unique.

**The `uri`** identifies a skill within a single server. It is the full resource URI of the skill's `SKILL.md`, such as `skill://acme/billing/refunds/SKILL.md`, and a host fetches it with `resources/read`. Supporting files sit under the same skill path as sibling resources with their own URIs. Retrieval always happens resource by resource, because the extension defines no packed or bundled form.

**The pair of server identity and `uri`** identifies a skill across servers. A URI is scoped to the server that serves it, so two connected servers can each publish `skill://refunds/SKILL.md`, and those are two unrelated skills. A host MUST keep both halves in its registry, its persisted approvals, its cache, and any tool or path through which the model reaches the skill. None of these may be keyed on the `uri` alone.